Two teams at a public library consortium wanted to add Claude-written book blurbs in mid-April 2025. The catalog backend was written in Java, and the events website in Ruby. Both leads preferred an official client that had left beta.

The answers differed at that moment. Anthropic's Java SDK (`anthropic-sdk-java`) had moved from beta to its first stable release on March 31, 2025, so the catalog team already had a stable library. The Ruby SDK (`anthropic-sdk-ruby`) had launched in beta only on April 9, 2025, so the website team faced a choice between building on the beta and waiting.

The wait ended on May 21, 2025, when the Ruby SDK moved from beta to its first stable release. From that date, both the Java and the Ruby SDK for the Claude API had stable releases, hosted under `github.com/anthropics`.